**I'm designing a retry wrapper for the Plugins API. After a server error or a response that never arrives, how should it classify requests?**

Use three classes for a `500`, a `503`, or a lost response from the Claude Enterprise Plugins API.

- **Repeat freely:** reads, marketplace validations, served-version changes, setting an installation setting, and setting a marketplace default.
- **Check first:** uploads of a plugin or version. The first attempt might have been stored, so find out before you resend it.
- **Reinterpret the 404:** deleting a plugin and removing an installation setting. If the first request went through, the repeat returns `404`. Count that as success, provided that the IDs in the request are right.